**PHP dev here. I queued some context with `$thread->append(...)`, Claude refused the turn, and I suspect the queued text caused it. How do I get rid of it?**

Rewording your next message won't remove it. With message threads (beta, header `message-threads-2026-08-12`), the SDK thread helper takes back only the messages passed to the refused call. Anything added through `$thread->append(...)` (`thread.append(...)` in most SDKs, `thread.Append(...)` in C# and Go), or supplied when you created the helper, stays staged: held and waiting to be sent. The next turn includes it in a new create request along with the conversation from before the refusal.

Since you think a staged message is the cause, read the fields and conversation from `$thread->params()`, remove that message, and start a new thread from the result. When the staged messages are fine, sending a rephrased message is enough.